Choosing between user OAuth and Server-to-Server (S2S) OAuth for Zoom Whiteboard MCP comes down to an order of preference with one condition. User OAuth is tried first. S2S becomes something to depend on only once the developer has confirmed that the app "can mint and execute with the required Whiteboard scopes." This advice comes from the authentication and identifiers reference for Whiteboard MCP in the partner-built Zoom plugin for Claude.